# How to build the Tier Design table in `k12-lesson-differentiation` (social studies)

Tier Design is the part of the social studies teacher plan that sets the three student groups side by side. The `k12-lesson-differentiation` skill, from Anthropic's k12-teacher-skills repository, tells Claude to build it as follows.

1. **Create one `table` block.** Three labeled paragraph stacks are never acceptable. The columns are Below (Group A), At (Group B) and Above (Group C), and a cell may hold "—" where a field does not apply.
2. **Fill Entry point / grounding.** Below lists the 4–6 key vocabulary terms addressed and says whether the sourcing routine is scaffolded through an annotation frame or already established. Above names the forward standard from the state's vertical alignment by code, with a gist of at most 10 words. At is "—".
3. **Fill Scaffolds / extension.** Use fragments, 25 words or fewer per cell: the Below scaffolds in play, the At supports, and the Above extension with the R7 quality type it meets. R7 is the skill's rule on progressive scaffolding, and it lists four types of genuine extension.
4. **Fill Conferring move** with one specific prompt for each tier.
5. **Write Worksheet tasks last**, in at most 40 words per cell. Read that tier's final worksheet from top to bottom and name each printed task in order: tasks with their printed scaffolds, tier-only add-ons, the exit ticket, the "If you finish early" anchor task and the Reflect prompt. List items without restating their text, leave out anything unprinted such as "on request" supports or a dropped organizer, and never copy another tier's cell.
6. **Add one note-style `callout`** after the table for the misconception watch. It gives the pattern and a teacher prompt in at most 2 sentences for each tier that needs one.